# Glossary: Five Terms Around Threshold Compaction

**Threshold compaction.** A beta feature of Claude Platform in which the API writes a summary of older context automatically when a conversation's input tokens reach a set trigger. On the Messages API, a developer opts in by adding a `compact_20260112` edit to `context_management.edits`. The trigger defaults to 150,000 input tokens and must be at least 50,000.

**Beta header.** A request header that gives access to experimental features and new model capabilities before they become part of the standard API. A feature still in beta, such as threshold compaction, names the header that a request needs.

**`compact-2026-01-12`.** The beta header value required for threshold compaction. Every Messages API request that uses the feature has to carry it, and the Messages API is the only API listed against it. The value is easy to confuse with the edit name `compact_20260112`: the header uses hyphens throughout, while the edit uses an underscore and an unbroken date.

**`/v1/messages` with `context_management`.** The endpoint, together with the request parameter, to which the data handling terms of threshold compaction apply.

**Zero data retention (ZDR) and HIPAA status.** The two data handling categories that are reported for the feature, and they have different outcomes. Threshold compaction is eligible for zero data retention, with restrictions that apply to Covered Models. It is not eligible for HIPAA. ZDR eligibility therefore does not carry over to the HIPAA column; each status has to be read separately.